A supply-chain analyst at a company with several sites notices that every one of her plant's parts begins with the same two letters, and she asks whether Claude could simply filter on that. During Claude for Manufacturing onboarding, Claude may propose it, for example asking "10 items start `PN-`; are those your parts?", but the user has to confirm; a pattern alone is never accepted. The plant's scope is three confirmed answers: the subsidiary, where the account has more than one; the locations that are this plant, by name or ID; and which items are its parts, given as an item class, a prefix such as `PN-`, or a list. The `data-consolidate` skill limits every pull to that scope. If the scope is missing, it reports "scope not set" as a gap and does not guess.